A general counsel at a mid-sized consumer goods company has one paralegal and a growing pile of intellectual property chores. New product names need checking, engineers keep submitting invention write-ups, and registration deadlines are scattered across calendars. She wants one tool that covers the routine first look.

IP Legal, a plugin listed in the Claude marketplace at claude.com/marketplace/plugins/ip-legal, is built for intellectual property (IP) practice. It runs first-pass trademark clearance and freedom-to-operate triage, and it screens invention disclosures for initial patentability. It drafts and triages cease-and-desist letters and DMCA takedowns, both when sending and when responding. The plugin also checks open source compliance, reviews IP clauses, and tracks registrations and renewal deadlines.

To install it, she opens the listing and selects "Add to Claude". The clearance and freedom-to-operate work is a first pass or triage, so neither one delivers a legal opinion.